**We'd like our self-hosted Claude Managed Agents server to reach Microsoft Foundry through Entra ID instead of an API key. Which setting turns that on?**

You select it by omission. With `inference.provider: foundry`, leave `ANTHROPIC_FOUNDRY_API_KEY` unset, and the server gets a Microsoft Entra ID token for one of these identities:

* A service principal. Set `AZURE_TENANT_ID`, `AZURE_CLIENT_ID`, and `AZURE_CLIENT_SECRET`.
* A workload identity on Azure Kubernetes Service.
* A managed identity.

Whichever you use, the identity needs an Azure role on the Foundry resource that allows calls to its model deployments.

On Kubernetes, the server chart passes no Azure variables. On Azure Kubernetes Service, set `server.serviceAccountName` to a service account with the workload identity annotation, and set `server.azureWorkloadIdentity` to `true`.